Months ago, the owner of a property management firm's Claude Enterprise organization let a lease-drafting plugin through in claude.ai although its content scan had failed. She now wants to withdraw that exception and asks the tools developer what leasing agents will notice.

Once a version stops being allowed in claude.ai, the Plugins API reports the verdict of that version's newest completed scan in `content_scan`. If the version is the served one (the one members receive) and its assessment then reads `fail` or `unknown`, the plugin is withheld from members, and no earlier version is served in its place.

To keep agents working, the developer can first move them to a version the scan does not withhold, such as one that is `completed` with `pass`, by setting `served_version_id` through `POST /v1/organizations/plugins/{plugin_id}`. That request pins the plugin, and a pin is permanent.